A contractor building a drug catalogue for a demo system needs one record per product, stating what the drug is and that it comes as a tablet. She also wants to know which fields she cannot leave out.

According to the resource examples reference in the `fhir-developer` skill of Anthropic's experimental Claude for Healthcare plugin, the FHIR R4 Medication resource has no required fields. The sample still fills in two coded elements, each from a different vocabulary. The drug itself goes in `code` using RxNorm, and the `form` uses SNOMED CT `385055001` (Tablet) from `http://snomed.info/sct`.

```json
{
  "resourceType": "Medication",
  "id": "123",
  "code": {
    "coding": [{"system": "http://www.nlm.nih.gov/research/umls/rxnorm", "code": "1049502", "display": "Acetaminophen 325 MG"}]
  },
  "form": {
    "coding": [{"system": "http://snomed.info/sct", "code": "385055001", "display": "Tablet"}]
  }
}
```